A developer at an education nonprofit wants to run Anthropic's teaching skills in her own setup. She wonders where the skills get their information about state standards and whether her setup will have it.

The skills in anthropics/k12-teacher-skills are written to make effective use of the Learning Commons Knowledge Graph, a Claude connector. It provides Claude with access to academic standards across all 50 states and to the progressions beneath those standards. The connector is included for all teachers using Claude for Teachers, so those users already have it.

Her own environment may be different. The repository's README gives direct advice for that case: "adapt the skills if your environment does not have access to these tools." She should first find out whether her setup can reach the connector, and adapt the skills if it cannot.